The Text Completions to Messages port means rewriting each `client.completions.create()` call as `client.messages.create()` when a project moves from 0.x to 1.x of the `anthropic` Python SDK. It is a breaking change, since the completions method no longer exists in 1.x. It is also the single change in that upgrade that is not mechanical. The prompt string has to be divided into `system=` and `messages=`, and the code that reads `completion.completion` has to read the text blocks of `message.content`.